`CCR_FORCE_BUNDLE=1` is an environment variable setting for Claude Code that makes `claude --cloud` upload a bundle of your local repository even when Claude Code would otherwise have the cloud session clone from the remote. Set it on the same line as the command:

```bash
CCR_FORCE_BUNDLE=1 claude --cloud "Run the test suite and fix any failures"
```

The bundle limits still apply, such as needing a git repository with at least one commit.